Resource types and arguments that your configuration relies on today may look different in a later release of the Anthropic Terraform provider. The provider is still in beta, and such changes can force edits to your Terraform code. You can keep the timing of those edits in your own hands, moving to a new release only when you decide to. The way to do that is to commit your Terraform lock file.